**How to Get Back Up to Date After Time Away with the Glean Plugin for Claude**

The Glean plugin for Claude has one skill and several agents that bear on the first day back from an absence.

1. **Ask for the overview.** Use the catch-up skill, whose trigger phrases include "what did I miss" and "catch me up". It covers a defined time window and reports the meetings, decisions, action items, mentions and important threads from that period.

2. **Look closely at the meetings.** The meeting-analyzer agent searches meeting transcripts and analyzes them. From those transcripts it pulls out decisions, action items and key discussion points.

3. **Sort activity by importance.** The activity-analyzer agent works on user activity data. It categorizes that data by priority, identifies patterns and extracts accomplishments.

4. **Follow up on a topic.** If a subject came up that needs more background, the enterprise-searcher agent looks for relevant information on it. Its search spans enterprise knowledge in documents, Slack, email and other sources.

5. **Read the documents that matter.** The doc-reader agent reads and analyzes enterprise documents. What it extracts can be key information, requirements or a structured summary.

The components divide by what they start from. The catch-up skill starts from a period of time, enterprise-searcher from a topic, meeting-analyzer from transcripts, activity-analyzer from activity data and doc-reader from documents. Decisions and action items appear in the descriptions of both catch-up and meeting-analyzer.